Back from two weeks of leave, a business development manager needs to catch up. He keeps a running roster of prospects in his firm's system and wants to see what is on it, along with the activity that was logged. Metal, available through the Claude marketplace, has tools for both kinds of record. Its three list tools are `list_lists`, `get_list` and `get_list_entries`; as the names indicate, a list and its entries are fetched by separate tools. Its two activity tools are `get_activities`, in the plural, and `get_activity`, in the singular. Lists and activities are both among the things Metal's listing says a user can search, alongside companies, deals, documents, people and workflows. According to that listing, Metal respects each user's Metal permissions, including the manager's.